# Pre-launch checklist: the network path for long Claude thinking

Use this list before shipping an app that streams thinking responses from the Claude API through clients, proxies or gateways.

1. **List every hop that has a timer.** For each one, find out what it waits for. A timer that waits for text is the risk, since Claude can think for a while without sending any.

2. **Expect a textless stretch on Claude Opus 5.6 and Claude Sonnet 5.6.** With `display: "summarized"`, which returns a summary of the reasoning, these models pause with no text and then send the summary in `thinking_delta` events. Progress updates and the remainder of the response stream as usual.

3. **Count every event as activity.** During thinking, the API holds the stream open with events that contain no text, empty `thinking_delta` events among them. Where a client or proxy gives up while waiting for text, either restart its timer on each event or give it a longer timeout.

4. **Check for LiteLLM's OpenAI-format routes.** Routes of the LiteLLM gateway such as `/chat/completions` discard the empty events. Long thinking can then end in a timeout. An app that never displays summaries is exposed as well.

5. **If step 4 applies, pick one remedy.** Any one of these is enough:

| Where the change goes | Change |
| --- | --- |
| Client | Raise the timeout |
| Request route | Use LiteLLM's `/v1/messages` route |
| LiteLLM proxy configuration file | Under `litellm_settings`, set `sse_keepalive_ping_interval_seconds` to `15` |

6. **Rehearse with a request that makes Claude think at length,** and send it through the same hops that production traffic uses.